# Capping total token use on a long agentic task with threshold compaction

Threshold compaction is a beta feature of the Claude Messages API (beta header `compact-2026-01-12`) that summarizes older context once input tokens reach a trigger you set. An agent that runs many tool-use iterations can consume a large number of tokens in total, and compaction offers a way to estimate that total. Set a `trigger`, turn on `pause_after_compaction`, and count the pauses. Multiplying the count by the threshold gives an estimate of cumulative usage.

This Python example allows about 3,000,000 tokens with a 100,000-token trigger:

```python
client = anthropic.Anthropic()
messages = [{"role": "user", "content": "Help me build a website"}]
TRIGGER_THRESHOLD = 100_000
TOTAL_TOKEN_BUDGET = 3_000_000
n_compactions = 0

response = client.beta.messages.create(
    betas=["compact-2026-01-12"],
    model="claude-opus-5-6",
    max_tokens=16000,
    messages=messages,
    context_management={
        "edits": [
            {
                "type": "compact_20260112",
                "trigger": {"type": "input_tokens", "value": TRIGGER_THRESHOLD},
                "pause_after_compaction": True,
            }
        ]
    },
)

if response.stop_reason == "compaction":
    n_compactions += 1
    messages.append({"role": "assistant", "content": response.content})

    if n_compactions * TRIGGER_THRESHOLD >= TOTAL_TOKEN_BUDGET:
        messages.append(
            {
                "role": "user",
                "content": "Please wrap up your current work and summarize the final state.",
            }
        )
```

Working the numbers: 3,000,000 divided by 100,000 is 30, so the thirtieth counted compaction satisfies the condition. At that point the code adds a user message asking for a wrap-up, which lets the task end gracefully.

Counting makes sense because one conversation can be compacted many times. Each time, a new `compaction` block carries a summary, and the most recent block describes the final state of the prompt, standing in for the content ahead of it.

The line that appends `response.content` matters as much as the counter. The `compaction` block has to travel back to the API in later requests, since that is how the conversation continues on the shortened prompt.